A real estate app shows Claude listing photos through signed storage links that expire every hour, so the link text in old messages gets refreshed. The developer worries that each new signature will invalidate the model's earlier reasoning.

For URL-sourced images and documents, the preserved thinking check on the Claude API compares the bytes, not the URL string. That check confirms the conversation before a replayed `thinking` block is unchanged, and a rotated URL that serves the same bytes passes it.

The real risk is a re-upload. If an agent replaces a photo and the link now returns bytes that differ from the first fetch, the check fails with pattern `image_url_resigned` and kind `media_content_changed`. When that diagnosis appears, the developer should examine URL re-signing and re-upload paths to find where the content itself changed.